**Change request: a dedicated federation rule for production deploys**

*Summary.* The deploy job in `your-org/your-repo` calls the Claude API from GitHub Actions using Workload Identity Federation (WIF), which exchanges GitHub's identity token for a short-lived Anthropic access token. This request adds a federation rule that trusts only that job's environment.

*Proposed match block.*

```json
"match": {
  "subject_prefix": "repo:your-org/your-repo:environment:production",
  "audience": "https://api.anthropic.com",
  "claims": {
    "repository_owner": "your-org"
  }
}
```

*Options weighed.* A rule should have the narrowest scope that still fits its workload. Four pins are on offer: `subject_prefix` can fix a single repository or a deployment environment, and `claims` can fix a branch through `ref` or the owner through `repository_owner`. For deploy jobs the environment pin is the fitting one, because environment-gated deployments carry a `sub` claim of the form `repo:<owner>/<repo>:environment:<name>`.

*Why the owner appears twice.* The prefix already contains `your-org`. The separate `repository_owner` claim is a defense-in-depth check in case `sub` parsing hits an edge case.

*Required change in GitHub.* Gate the `production` environment with required reviewers as part of this rollout.

*Expected side effect.* An ordinary push run in the same repository has a `sub` ending in `ref:...`, and a pull-request run has one ending in `pull_request`. Neither matches this prefix. Such a mismatch in `sub` format is the most common GitHub Actions-side reason for a denied exchange, and it is recorded as `match_subject_prefix`.

*Where to confirm.* After rollout, check attempts on the Claude Console's authentication history page at `https://platform.claude.com/keys/workload-identity?tab=history`. An attempt's entry shows why it was denied in most cases.